The Anthropic webinar "Best Practices: Claude for Excel and Claude for PowerPoint" covers how to connect Claude to the tools a person already uses. It does this through connectors, which link Claude to other apps and are available for Google Drive, Gmail and dozens of other enterprise tools. With them, Anthropic says, users can bring live data and context directly into their decks and spreadsheets without switching between apps.